**I pasted the first line of the error into a ticket. Anything else needed?**

*My Claude API request fails with a 400 about thinking blocks and I can't solve it. I was about to send support a cropped screenshot.*

Send two things. The first is the `request-id` header of the response that failed. The second is the whole error message, uncropped.

The full text matters because several thinking errors look alike when shortened. These two end in the same words and have different causes:

```text
messages.{i}.content.{j}.thinking.cache_control: Extra inputs are not permitted
thinking.adaptive.budget_tokens: Extra inputs are not permitted
```

The first comes from a cache breakpoint on a thinking block, and the second from a token budget sent with adaptive thinking. Copy the message as text from start to end.